Suppose a developer changes `ANTHROPIC_WORKSPACE_ID`, yet Workload Identity Federation tokens from the Anthropic SDK keep their earlier workspace. One explanation is a loaded configuration file that already sets `workspace_id`. Environment variables act as gap fillers in that situation: they provide values for omitted fields and never displace explicit ones. Had the file left `workspace_id` out, the variable would have supplied it. The named file whose explicit fields win in this way is the configuration profile.